**Q: Can I spot-check a single pod mid-rollout to confirm that our Helm MCP tunnel (Claude Enterprise) uses the forward proxy?**

No on both counts: the check waits for the rollout, and it covers all pods. Let the rollout end first, then list the gateway pods and confirm that no old pod remains:

```bash
kubectl -n mcp-tunnel get pods -l app.kubernetes.io/component=gateway
```

Next, run the tunnel client's `doctor` command, which reports how the client reaches Anthropic, once for each pod in that output:

```bash
kubectl -n mcp-tunnel exec <pod> -c tunnel-client -- \
  /tunnel-client doctor --config /etc/tunnel-client/config/tunnel-client-config.yaml
```

Substitute each pod's name for `<pod>`. If the install isn't named `mcp-tunnel`, use its name in both commands. The direct route to Anthropic should stay open until the check passes.